**At which point of the upgrade does the signing key get replaced, if at all?** *A former admin's notes say our self-hosted Claude Managed Agents encryption key was rotated once over a suspected leak.*

Those notes put you in the group that should do it. If the encryption key was ever rotated because it might have leaked, replace the signing key during the upgrade. The slot for it is right after you have a database backup made without errors and before you start the new release, meaning before the `helm upgrade` commands on Kubernetes or the stack switch on Docker Compose.

How long ago the rotation happened doesn't matter. The reason for it does, and a suspected leak is the condition that triggers this step.